**Do I still have to continue paused turns by hand? My Claude TypeScript code has a branch for `pause_turn` from a while back.**

That depends on your SDK version. Starting with `@anthropic-ai/sdk` 0.121.0, the beta tool runner (`client.beta.messages.toolRunner`) resumes a turn with `stop_reason` `pause_turn` on its own. It also means a paused turn should not be mistaken for a truncated tool input. When you check a streamed turn for a cut-off tool call, let both `tool_use` and `pause_turn` through:

```typescript
const message = await messageStream.finalMessage();
const hasToolUse = message.content.some((b) => b.type === "tool_use");
const cutOff =
  hasToolUse &&
  message.stop_reason !== "tool_use" &&
  message.stop_reason !== "pause_turn";
```

When `cutOff` is true, stop before the runner executes the tool. `messageStream` is one iteration of the streaming runner.